After a failed attempt to update a Claude workspace's rate limits, you can retry with the identical request. Entries state final values, an integer to set or `null` to clear, so applying one twice has the same result as applying it once. Consider concurrent edits, though. If a colleague changed `requests_per_minute` between your first attempt and your retry, and your request names that limiter type, the retry overwrites their value. Types your request omits are left alone. This is how resends work on the Rate Limits API's Set Workspace Rate Limits endpoint.